**Why would I patch Kubernetes objects with an empty `{}`? A colleague says our self-hosted Claude Managed Agents sandbox migration on GKE needs it.**

Your colleague is right. In the fourth step of the move from the Agent Sandbox `v1alpha1` API, the empty merge patch is how every object gets stored as `v1beta1`. The loop lists four resource types across the whole cluster and patches each object. If other applications use Agent Sandbox, migrate their objects before running it.

```bash
for type in sandboxes.agents.x-k8s.io sandboxclaims.extensions.agents.x-k8s.io \
  sandboxtemplates.extensions.agents.x-k8s.io \
  sandboxwarmpools.extensions.agents.x-k8s.io; do
  kubectl get "$type" -A \
    -o jsonpath='{range .items[*]}{.metadata.namespace} {.metadata.name}{"\n"}{end}' |
    while read -r namespace name; do
      kubectl -n "$namespace" patch "$type" "$name" --type=merge -p '{}'
    done
done
```

Fix any refused patch, and rerun until every line ends in `patched (no change)`.